**Q: Can the bull and bear cases in an initiating-coverage report just be narrative, with no numbers?**

No. Scenario Analysis is marked critical in Task 5 (Report Assembly) of the initiating-coverage skill, in Anthropic's anthropics/financial-services repository, and it "Must have specific quantified parameters for each scenario". The bull case needs specific parameters, catalysts, probability and valuation. The base case is presented as the most likely scenario, with a rationale. The bear case sets out downside triggers and parameters. Claude is also told to include a comparison table and analysis. The whole Scenario Analysis runs 1,500-2,000 words.